Four inputs to a cash forecast are meant to come from the accounting ledger: receivables aging with due dates, payables with due dates, recurring fixed costs and the cash balance. No particular product is preferred for them, though some ledgers cover only part of the list. An owner on Xero, Zoho Books, QuickBooks, NetSuite or MYOB gets these legs from whichever system is connected, as far as it can provide them. This rule that ledgers are peers belongs to cash-flow-snapshot, a skill in Anthropic's small-business plugin.